**I write Java and my teammate writes C#. We're both attaching skills to agents in Claude Managed Agents and keep disagreeing on field names. What does one entry hold?**

Three fields, and you may both be right about the spelling. Each entry in the agent's `skills` array (`Skills` in C# and Go) has:

- `type`: `anthropic` for a pre-built skill or `custom` for one authored in your workspace.
- `skill_id`: a short name such as `xlsx` for Anthropic skills, or the `skill_*` ID for custom ones.
- `version`: optional, a specific version or `latest`, with `latest` as the default.

In Java the identifier field is `skillId`. In C#, as in Go, the three are `Type`, `SkillID`, and `Version`. PHP spells the identifier `skillID`. The feature is in beta.